**Quick one: is there an endpoint that enumerates skills, and which beta flag unlocks it?**

There is an endpoint, and it needs no flag. On the Claude API, Agent Skills are packages of task-specific instructions and files that Claude loads when they are relevant, and you list the available ones with:

```
GET /v1/skills
```

Send it without a beta header. Check it before you write the `container` parameter of a Messages API request, because that parameter names each skill by its `skill_id`, for example Anthropic's pre-built `docx` or `pdf`. The Messages call that uses a skill, `client.messages.create(...)` in the Python SDK, takes no beta header either.